**Custom roles** is the member setting that an Inference hooks exclusion depends on. In a Claude Enterprise organization, a member skips inspection by the AI security server only when set to **Custom roles** and also assigned an excluded role. The exclusion applies to that user's interactive sessions. Only custom roles that the organization created can be excluded, and built-in roles aren't offered. When **Check files** (beta) is on, the member's files get no check either, and the organization's file size limit doesn't apply to that member.